Groups of 2 to 150 people can get Claude Cowork, Claude's capability for multi-step work in chosen files and tools, at a listed $20 per seat per month, before applicable tax and subject to usage limits. That price belongs to Anthropic's Team plan. Seats can be managed on a self-serve basis, and extra usage is offered at API rates. Whether a seat is standard or premium, it comes with Cowork and with the Slack plugin. Anthropic may change the price and the plan.